Two different bodies of text matter to a large language model, and they are easy to mix up. One is the large corpus of data used to train it. The other is the text it can consult and cite back to at the moment it is producing output, which serves as a kind of working memory. For Claude and other language models, the amount of text in that second category is called the context window.